**The path for streaming a Bedrock thread's events in Go**

A session's event stream lives at a path ending in `/events/stream`, yet a thread's stream drops the `events` segment: it is GET /v1/sessions/{session_id}/threads/{thread_id}/stream. In the beta Bedrock namespace of anthropic-sdk-go, that request produces a lone return value, an `*ssestream.Stream` of `anthropic.BetaManagedAgentsStreamBedrockSessionThreadEventsUnion`, so there is no `err` variable to assign. The Go method is `StreamEvents` on `client.Beta.Bedrock.Sessions.Threads.Events`.

```go
var params anthropic.BetaBedrockSessionThreadEventStreamParams
stream := client.Beta.Bedrock.Sessions.Threads.Events.StreamEvents(ctx, threadID, params)
```